`inference.model_fallback` is `true` by default on a self-hosted Claude Managed Agents server and has effect only with the `anthropic` provider. While it is on, model calls request server-side fallback, which adds a `fallbacks` field and this header:

```
anthropic-beta: server-side-fallback-2026-07-01
```

A proxy named in `ANTHROPIC_BASE_URL` might not accept the field or the header. When such a proxy answers `400` or `422`, the server repeats the call with both removed. The setting's environment variable is `CMA_INFERENCE__MODEL_FALLBACK`.